**Which header a multiagent request must carry**

To create or update a Claude Managed Agents agent with `multiagent: {"type": "multiagent_20261001", ...}`, the request has to opt in to the beta. This applies outside Amazon Bedrock, where only the older `coordinator` type is accepted in the first place. Code that goes through the SDK's `client.beta.agents` and `client.beta.sessions` methods already sends the right value. The required beta header is `managed-agents-2026-04-01`.